Choosing an auth model for Zoom MCP (Model Context Protocol) tools in the Zoom plugin for Claude comes down to user-level OAuth through a General app, since that is the documented execution path. Server-to-Server OAuth should not be relied on as a supported MCP auth model in this plugin. Both points appear first among the critical notes of the plugin's `zoom-mcp` skill.